**Side-by-side tutorial: one sheet-music catalog, two ways into Claude (Python SDK)**

A music shop can hand its catalog PDF to `claude-opus-5-6` as base64 data or as an uploaded file. Both routes end in a `document` content block for the Messages API.

*Route A: base64.* The encoded PDF travels inside the request.

```python
import base64

with open("document.pdf", "rb") as f:
    pdf_data = base64.standard_b64encode(f.read()).decode("utf-8")

block = {
    "type": "document",
    "source": {"type": "base64", "media_type": "application/pdf", "data": pdf_data},
}
```

The bytes do not have to come from disk. When the catalog lives online, `httpx2.get(pdf_url, follow_redirects=True).content` supplies them in place of `f.read()`, and the encoding step stays the same.

*Route B: Files API.* The PDF is uploaded, and the request names it by `file_id`.

```python
import anthropic

client = anthropic.Anthropic()
with open("/path/to/document.pdf", "rb") as f:
    file_upload = client.files.upload(file=("document.pdf", f, "application/pdf"))

block = {"type": "document", "source": {"type": "file", "file_id": file_upload.id}}
```

*Shared final step.* Either block is followed by a text block with the question.

```python
import anthropic

client = anthropic.Anthropic()
message = client.messages.create(
    model="claude-opus-5-6",
    max_tokens=1024,
    messages=[
        {
            "role": "user",
            "content": [block, {"type": "text", "text": "Which pieces are for cello?"}],
        }
    ],
)
```

*Which route fits.* Route B is the choice when the catalog will be consulted again and again, or when the shop wants to skip encoding overhead. The platform can settle the matter first. Base64 is the only accepted source on Amazon Bedrock, Amazon Bedrock (bedrock-runtime) and Claude Models on Google Cloud (Google managed). Microsoft Foundry accepts `file_id` sources only with a Hosted on Anthropic deployment.